# Design note: six tools become three in a Claude Messages API assistant

**Context.** Meridian, a fictional engineering consultancy, runs an internal assistant for questions about projects, permits, and billing. Each tool is declared to Claude by a tool definition, a JSON block sent in the `tools` list of every request and made of `name`, `description`, `input_schema`, and optionally `input_examples`.

**Problem.** The first set had six thin tools with one-line descriptions. Four returned one project fact each, and their overlap left Claude guessing which ones a question needed. A good description can't help much when tools do nearly the same job.

**Decision.** The four merge into `lookup_project_status`, whose `fields` parameter says which facts to return. The permit and billing tools do different jobs, so they stay.

```json
{
  "name": "lookup_project_status",
  "description": "Returns current facts about a single Meridian …",
  "input_schema": {
    "type": "object",
    "properties": {
      "project_id": {
        "type": "string",
        "description": "Full Meridian job number in the format MEG-YYYY-NNNN, e.g. MEG-2026-0142."
      },
      "fields": {
        "type": "array",
        "items": {
          "type": "string",
          "enum": ["phase", "status", "lead", "hours", "deadline", "site", "client"]
        },
        "description": "Which fields to return. Omit to return everything."
      }
    },
    "required": ["project_id"]
  },
  "input_examples": [
    {"project_id": "MEG-2025-0417", "fields": ["lead", "hours"]},
    {"project_id": "MEG-2024-0233"}
  ]
}
```

The description is shortened above. `project_id` is a required string, and `fields` is an optional array restricted by an `enum`.

**Result.** In a Claude Academy demo recorded in September 2026, Claude Sonnet 5 (`claude-sonnet-5`) answered the same 30 questions with each set. It scored 14/30 (47%) with the six thin tools and 26/30 (87%) with the three consolidated, rewritten ones. Newer models may give different results.